Two days after creating an organization, the founders of a podcast show-notes generator load-test their Claude API integration. Rate limit errors arrive well before the standard numbers that Anthropic publishes, and they suspect a bug in their request queue.

A likely explanation is the Evaluation tier. Claude API limits are defined by usage tier, and new organizations, along with those that have limited usage history, may start in Evaluation. Its limits sit below the standard published limits while account history is being established. Anthropic uses these starting limits as part of preventing fraud and abuse.

The founders can confirm their tier and current limits on the Claude Console's Rate limits page, `platform.claude.com/spending/rate-limits`, and size the load test to the figures shown there. The starting limits increase automatically as the organization builds usage history.